After a week away, a letting agent wants to look back over her calls: the ones she missed, the ones filtered out, and one in which a plumber quoted a date that she can't recall.

The Popcorn plugin, which connects a phone number to Claude, includes a set of tools for reviewing calls. Five of them are listing tools: `list_calls`, `list_agent_calls`, `list_missed_calls`, `list_screened_calls` and `list_follow_ups`. The others are `search_calls`, `get_call_details`, `get_transcript` and `mark_call_read`. Popcorn's Claude marketplace listing says that a user can ask Claude what a caller said, find a detail in a transcript, or catch up on follow-ups from the week, so she can put the plumber question to Claude in ordinary words.